Say two essay topics need outlines from `claude-opus-5-6`, submitted together as a Claude API Message Batch. In Ruby, each topic becomes a hash that pairs a `custom_id` label with `params` (the `model`, `max_tokens` and `messages`). The array of hashes goes to `client.messages.batches.create` as `requests:`. Processing may last as long as 24 hours, so save the `id` of the batch object that the Claude Ruby SDK returns.

```ruby
requests = ["tides", "volcanoes"].map do |topic|
  { custom_id: topic,
    params: { model: :"claude-opus-5-6", max_tokens: 16000,
              messages: [{ role: "user", content: "Outline an essay on #{topic}" }] } }
end
batch = client.messages.batches.create(requests: requests)
puts batch.id
```